`InvalidRequestError`, `MethodNotFoundError` and `ParseError` all extend the `Error` object in the Model Context Protocol (MCP) schema, version 2026-07-28. Each one fixes `code` to a single value: -32600, -32601 and -32700 respectively. Each inherits a required `message` string, which SHOULD be limited to a concise single sentence, and an optional `data` field whose value the sender defines, such as detailed error information or nested errors.

```ts
interface InvalidRequestError {
  message: string;
  data?: unknown;
  code: -32600;
}
```